**We're configuring a macOS desktop client for Zoom Video SDK. I assume the SDK secret has to be set in the Mac app alongside the key, since both are required. Correct?**

No. The macOS Video SDK reference in the partner-built Zoom plugin for Claude (GitHub repository anthropics/knowledge-work-plugins) marks `ZOOM_VIDEO_SDK_SECRET` as "Yes (server only)". It is required, but it belongs on your server rather than in the desktop app. Its purpose is JWT signing for the Video SDK token, meaning the secret signs the JSON Web Token. You find its value in Zoom Marketplace -> Video SDK app -> App Credentials. The desktop app fetches its token from the URL held in `VIDEO_SDK_TOKEN_ENDPOINT`.